**Q: How can a script run by Claude Code's Bash tool find the session ID? I thought only hooks got it.**

Hooks do receive a `session_id`, but Bash commands have access to it as well. Claude Code 2.1.132 (May 6, 2026) added the `CLAUDE_CODE_SESSION_ID` environment variable to the Bash tool's subprocess environment. Its value matches the `session_id` passed to hooks, so you can line up output from a script with records that your hooks write for the same session:

```bash
echo "$CLAUDE_CODE_SESSION_ID build started" >> builds.log
```

This requires version 2.1.132 or later.